A session that a Claude Code `PreToolUse` hook deferred doesn't automatically get its earlier permission mode back when resumed with `-p`. It begins in whichever mode a fresh `claude -p` run would, so a session started with `--permission-mode` or `--dangerously-skip-permissions` needs that flag repeated. Plan mode is the case that can be resumed, on Claude Code v2.1.246 or later and subject to further conditions. The plan has to be presented for approval, which is why `--resume` is paired with `--permission-prompt-tool`.